An on-call engineer sees that a research agent has started behaving oddly and wants every one of its sessions halted, without touching the other agents on the host. The openshell-policy reference (`managed-agents/self-hosted-sandboxes/openshell-policy` in anthropics/claude-quickstarts), which runs Claude Managed Agents tools in NVIDIA OpenShell sandboxes, handles this with a stop. A stop is an entry in the ledger, the reference's record of decisions, and it carries a scope: one session, every session of an agent, of an environment or of a profile, or all sessions.

`agentpolicy stop` writes that entry before doing anything else. From that moment the dispatcher refuses the covered sessions, because it runs `agentpolicy stopped` before any sandbox is created, reused or restarted. `grow`, the process that decides an agent's proposals for more access, decides nothing for them.